**Can Claude Cowork have account briefs ready automatically before my Monday prospecting?**

I'm tired of building them while a prospect waits on hold.

**Answer:** Use a scheduled task. Either ask Claude to set one up in the conversation, or open Scheduled in the sidebar. A request can look like this:

```
Set up a scheduled task for every Monday at 7am: run /account-research on the next five accounts in my target list and write each brief to the matching folder under Accounts.
```

Here /account-research is the Sales plugin skill that researches a company or person, and you can customize it to your own standards first. Every Monday at 7:00 AM, the task runs it on the next five accounts in your target list and writes each brief to its account folder, ahead of your prospecting block.